# Memo: what a team takes on when it brings its own bucket to EFS

**To:** platform leads planning operations for customer-owned storage

**Feature standing.** Enterprise Frontier Safeguards (EFS) lets a workspace use an Amazon S3 or Google Cloud Storage bucket that the organization owns. EFS is in beta, and the organization's agreement with Anthropic governs its availability. Examples of such agreements are the Internal use only terms, the Commercial Terms of Service, and the Service Specific Terms.

**Visibility for people.** In the Claude Console, open the Data retention page at https://platform.claude.com/data-controls/retention, select **Organization** at the top, and look under **Storage destinations**. Each bucket, from either cloud, shows **Needs setup**, **Ready**, **Active**, **Failed last check**, **Draining**, or **Deleting**.

**Visibility for scripts.** Amazon S3 buckets can be listed through the Admin API:

```
GET /v1/organizations/external_storage?limit=1000
```

The newest buckets come first. Without `?limit=`, a page holds 20; 1,000 is the largest page. A script moves on by passing the response's `next_page` value as `?page=`.

**A limit on Anthropic's daily check.** A pass doesn't cover everything. The bucket's IAM roles for Transcripts and Safety Cases can be failing on a day when the check succeeds, so a clean status shouldn't be reported as proof that those roles work.

**An obligation that outlasts use.** Once the last workspace stops using a bucket, it becomes **Draining** (`status.type` `draining` in the Admin API for Amazon S3). The organization must keep the bucket in place and leave Anthropic's access to it intact. Daily checks continue in this state. A failure doesn't change the **Draining** label, though Anthropic usually still sends an email about it.